Priya runs a small team that maintains a Python service, and she has spent two weeks hand-building a program that reads a repository, runs the test command, and patches the code. Her homemade loop keeps losing track of what it has already seen, and she suspects she is rebuilding something that exists.

The Claude Agent SDK covers this ground. It offers Claude Code as a library for building production AI agents. A developer who adopts it gets the tools that power Claude Code, the same agent loop, and the same context management, and controls them from code written in Python or TypeScript. Since Priya's service is already in Python, she can drop her custom loop and program against the Agent SDK's Python version. A colleague working in TypeScript would get those same three pieces from the TypeScript version.